Claude Managed Agents (beta) rate limits are requests-per-minute (RPM) caps applied per organization to the Managed Agents endpoints. They are separate from the token limits of the Messages API. The separation covers the endpoint calls only: model inference that runs inside a session still draws from the organization's standard ITPM and OTPM limits, meaning input tokens per minute and output tokens per minute.